**Q: I built several scheduled tasks in Claude Cowork on my desktop machine. Do I need to recreate them by hand to get them running in the cloud?**

That depends on your plan. On Pro, Max, and Ultra, the Claude Cowork scheduled tasks you created on your computer move to the cloud automatically, with nothing to rebuild. Team and Enterprise plans get the same automatic move, but only when Cowork in the cloud is turned on. Before setting anything up a second time, click "Scheduled" in the left sidebar and look over your tasks, since ones that already moved to the cloud keep running.